**Showing worktree session details in a Claude Code status line**

During a worktree session, a Claude Code status line script can print the worktree's `name` and `path`, its `branch`, and the directory and branch from before entering it (`original_cwd`, `original_branch`). Outside such a session none of these values are sent. Hook-based worktrees add a further gap, because the two branch fields may be missing for them. The top-level `worktree` object in the stdin JSON holds all five.

```bash
jq -r '.worktree.branch // empty'
```